**Q: How is the math worksheet laid out in Anthropic's `k12-lesson-plan-creation` skill, and how much writing space do kids get?**

The student page is the `id: "student_materials"` document in `lesson.json`, and it starts from a skeleton meant to be adapted. A warm-up holds the anchor task, then practice pairs each problem with an `answer_box`, then a `page_break` precedes the exit ticket. The warm-up group looks like this:

```
group[ from_shared:anchor_task, answer_box ]
```

A bare `answer_box` sizes itself to the grade band, and `ruled: true` is used when the answer is composed sentences. A sentence support, set as plain text before the box, goes only on the one problem whose hard part is the writing move.